A financial advisor in a small practice spends her mornings drafting market notes in Claude and wants a particular asset manager's current views available in the same window, without switching to a separate website. The Claude Marketplace has a listing for this: the Capital Group plugin, at claude.com/marketplace/plugins/capital-group, which gives access to Capital Group's latest investment thinking right inside Claude. The listing describes it as "Investment and portfolio insights, right in your workflow" and carries an "Add to Claude" button.

Before she adds it, she should check one condition. The Capital Group plugin requires a Capital Group Capital Ideas Pro account. If her firm already has her set up with Capital Ideas Pro, she can add the plugin from its Marketplace page; without that account, the requirement is unmet.